How specific can a search for people be? Dana sells budgeting software and cares only about senior finance staff who are new in their jobs at one particular company. She has added Clay to Claude and is unsure how to phrase what she needs, or where the answer will appear.

The Clay listing in the Claude marketplace offers an example request written as an ordinary sentence: "Find VP-level finance leaders at Okta who joined in the last 6 months." That single line combines a seniority level, a function, a company and a time window. Dana can follow the same pattern with her own target company. The listing says Clay returns results directly in the Claude chat, so she reads the answer in the conversation where she asked.